# The escalation summary rules of the siege skill

The math-proof plugin for Claude Code includes `/math-proof:siege`, in which a judge rewrites a running summary after every round of worker queries. Starting at round ESC_ROUND, four further rules govern that summary: Standing results, Dead ends, The chain and the missing statement, and Progress test. The order of writing matters. The judge saves the carried-forward material and the first two rules' content before working out the third, which requires mathematics of its own, because a message spent only thinking can be cut off and whatever was not written disappears.

Standing results collects, each with its locator (the name of the query that produced it), every PROVED ledger line of three kinds: a theorem about the problem in general, for all parameters; an exact reformulation or reduction of the goal to a named simpler or classical statement; and a complete solution of a natural special case. An entry is never removed. It is marked 'not on the current line' instead, because the final document is built around these results if the goal is not reached.

Dead ends sets a high bar for abandoning a route. A route counts as dead only through a precise statement that was REFUTED and the result file that refuted it. A single file reporting an obstruction, a failed search inside one ansatz or candidate, or only partial reach closes that candidate alone. The route goes under open gaps as 'set aside, not refuted' and can be attacked again.

The progress test looks at the last two rounds. It accepts only a proof of the missing statement (the one unproved step the goal still needs), a proof of the goal, a new PROVED result for every admitted object that shortens the chain, or a strictly simpler, not merely narrower, missing statement.